**Q: In the Claude Ruby SDK I expected `run_until_finished` to return Claude's final reply, but it doesn't act like a single message. What does it give back?**

It returns all of the messages, where you were expecting only the last. `run_until_finished` is a method on the tool runner, the beta helper created with `client.beta.messages.tool_runner(...)` that runs the tools Claude calls. Treat its return value as a collection and iterate over it. Here `GetWeather` and `CalculateSum` are your `Anthropic::BaseTool` subclasses:

```ruby
client = Anthropic::Client.new
runner = client.beta.messages.tool_runner(
  model: Anthropic::Model::CLAUDE_OPUS_5_6,
  max_tokens: 1024,
  tools: [GetWeather.new, CalculateSum.new],
  messages: [{role: "user", content: "What's 15 + 27?"}]
)

all_messages = runner.run_until_finished
all_messages.each { |msg| puts msg.content }
```

This differs from Python's `until_done()`, which returns the final message alone.